Every month the head of developer productivity at a game studio asks engineers in a survey how often they started coding work with Claude. The answers are rough guesses, and she would like an actual count.

The Compliance API activity feed can supply one. A Claude Code session is one coding interaction with Claude, and the `ccr_session_created` activity records that a session was created. The activity identifies the session through `session_id`, which looks like "cse_01HX...".

```
GET /v1/compliance/activities?activity_types[]=ccr_session_created
```

The endpoint lists activities for the authenticated tenant, meaning the caller's parent organization, or the organization itself when it has no parent. To build her count she collects the `session_id` values across all pages. A short page does not mean the end of the list, so she continues until `has_more` is `false`.